**Why an archived environment is missing from the list**

An environment that has been archived does not show up in a plain call to the Claude API's beta List Environments endpoint, `GET /v1/environments`. That is the default behavior: archived environments are left out unless the caller asks for them. To get them back in the results, add an optional boolean to the query string and set it to true. The parameter is `include_archived`, which is false when nothing is sent.

```
GET /v1/environments?include_archived=true
```